**An empty or unrecognized `allowedProviders` list in Claude Code**

`allowedProviders`, the managed setting that lists which API providers Claude Code may use, permits nothing when it is an empty list. Claude Code then can't start on the machine and prints:

```text
Your organization's managed settings allow Claude Code to use no API provider at all (allowedProviders is an empty list), so it cannot start on this machine.
```

A list whose entries are all unrecognized produces the same message with a different parenthetical, `(allowedProviders lists only unrecognized entries)`.